`inference_geo`, the Claude API parameter that selects where model inference runs, is not supported on models older than Claude 4.6. A request to one of these older models that includes the parameter returns a 400 error. Standard pricing applies to these models, and the 1.1x multiplier for US-only inference belongs to Claude 4.6 and later models only.